**We swept a lot of model, effort and thinking combinations for our Claude API workload. Running every one three times would eat the budget. Must we?**

You don't need to. In a measured latency search (many latency changes weighed on an eval), the three-full-pass standard applies only to the chosen results and to the baseline, your current setup. Every other configuration, meaning any other combination of model, effort and thinking, can stay at a single pass.

There is one condition: mark those single-pass numbers as indicative wherever they appear. Don't confuse that label with "provisional", which is for a chosen result that has fewer than three full passes behind it.